# Decision guide: the diff from Claude Fable 5.1 is bigger than expected

An oversized change from a Claude Fable 5.1 coding agent can have several causes. Identify which one applies before editing the prompt.

**Did the model reproduce a whole file for a small edit?** Claude Fable 5.1 does so more readily than Claude Fable 5. The finished file is usually the same, so the loss is output tokens and time. If the file is short or most of it was changing anyway, that extra cost does not apply. Otherwise append this to the system prompt or the first user message, which matches Claude Fable 5's behavior on small and medium changes:

```text
The number of tokens used to edit files is best minimized, all else being equal. Therefore, when it will not affect the end result, try to surgically edit a file rather than rewrite the entire thing.
```

**Does the change touch nearby code or add behavior nobody requested?** That can happen on open-ended feature tasks. Say explicitly what to leave out. Anthropic's scope instruction cuts unrequested additions and committed test code substantially, without a measurable effect on task success.

**Are there more test files than the change warrants?** This part of the scope instruction applies:

```text
Verify your work however you like; scratch scripts and quick checks need not be kept. Commit tests only where the task asks for them or this repository already keeps tests for this kind of change, sized like the neighboring test files — roughly one focused test per stated behavior — and don't turn scratch checks into additional permanent test files.
```

Checking stays unrestricted, and only committing is limited. A test belongs in the commit under either of two conditions: the task requested it, or the repository already tests such changes. A task with three stated behaviors then yields about three focused tests.